The Morning Consult plugin for Claude provides eight tools, as shown on its Claude Marketplace listing. Each tool name starts with the prefix `morningconsult_`, and the listing gives them in alphabetical order:

```
morningconsult_active_tenant
morningconsult_data
morningconsult_datasources
morningconsult_list_tenants
morningconsult_query
morningconsult_search_metrics
morningconsult_search_questions
morningconsult_set_active_tenant
```